**Q: The Claude Code process crashed partway through a streaming-input session in my Claude Agent SDK app. What's the first thing to try for recovering the spend?**

Go back to the result message of the turn before the crash. In streaming input mode, one `query()` call carries several user turns and each turn emits its own result, and that earlier result holds the running total. The crash itself leaves either no final result or an `error_during_execution` result that may be zeroed.

Two situations rule this method out: no result arrived before the crash, or the turn before the crash was the `/clear` itself, in which case its result covers only the reset. In either situation, sum the `usage` on assistant messages instead, which recovers only main-loop input and cache tokens.